# Archiving and audit reporting through the Claude Compliance API

The Claude Compliance API lets security and compliance platforms read Claude activity so that it can be monitored in tools a company already runs. It is available to Claude Enterprise plans and Claude Platform customers. Several integrations built on it concentrate on keeping records and producing audit evidence.

Global Relay builds an archive. Through the Compliance API it captures Claude Enterprise conversations, files, artifacts and projects in a compliant archive. That archive supports eDiscovery, supervision and retention requirements under regulations such as SEC Rule 17a-4 and FINRA rules.

Hadrius describes itself as agentic compliance infrastructure for firms regulated by the SEC and FINRA. Its Claude integration writes conversations and activity into a compliant books-and-records archive and adds automated surveillance. Advisers and broker-dealers are the intended users, since they can adopt Claude while still meeting recordkeeping and supervision obligations.

IBM Guardium approaches audit from the side of data access. It helps organizations monitor how agentic AI systems access and use data, and helps keep autonomous activity inside approved security boundaries. Guardium supplies ready-to-use templates, customizable policies, continuous audit workflows and compliance reporting aligned to frameworks such as EU AI Act, AIDA, PCI, SOX, HIPAA, GDPR and CPRA.

PineSMITH, a product of ForceAI Security, offers broad enterprise visibility. It covers Claude activity, users, chats, files, projects and governance events, along with audit-ready compliance data.

One limit applies regardless of vendor. Conversation content, meaning prompts and model responses, is not available through the Compliance API for the Claude Platform, which exposes activity feed events instead. Archiving chats therefore depends on Claude Enterprise.